**Worked example: a scheduling agent built with the ElevenLabs plugin for Claude**

Suppose the owner of a bicycle repair shop wants an AI voice agent that books repair appointments. Appointment scheduling is one of the uses that the ElevenLabs listing in the Claude marketplace names for ElevenAgents, its natural-sounding voice and chat agents. The others are customer support, phone answering, billing questions and lead qualification.

The owner starts by telling Claude what the agent should be, since ElevenAgents agents are created by describing what is wanted: "Create a voice agent that schedules repair appointments for my shop."

Next the owner wants to add the shop's information to a knowledge base. The plugin lists `agents_create_kb_text` and `agents_create_kb_url`, whose names refer to text and to URLs, and `agents_create_kb_folder`, which refers to folders. For later tidying, the list also holds `agents_delete_kb_document`, `agents_bulk_move_knowledge_base` and `agents_bulk_delete_knowledge_base`.

After the agent has handled some conversations, the owner asks Claude to review them. The plugin supports reviewing conversations, reading transcripts and exploring the topics that agents handle, so the owner can see what customers bring up.

The transcripts lead the owner to plan some edits. Prompts, voices, languages and first messages can all be updated from the chat, and the owner decides on a longer prompt and a new first message. Before making those changes, the owner asks for an estimate of large language model (LLM) usage and cost, which the plugin offers at that stage; its tools include `agents_calculate_llm_usage`. With the estimate in hand, the owner asks Claude to apply the updates.